Claude Approvals can be switched for an entire Claude organization in three ways: a person changes it in the organization's settings, a policy file in one of the organization's repositories turns it on, or Anthropic staff turn it off. The policy-file and Anthropic-staff routes occur only when the organization has not saved a value of its own. In the Claude Compliance API activity feed, the actor tells them apart: a person, a `system_actor` for the policy file, or an `anthropic_actor` for Anthropic staff. All three are logged under `claude_code_approvals_org_settings_updated`, which `GET /v1/compliance/activities` returns.